**404 and failed calls from the Security posture endpoint**

The Compliance API's Security posture endpoint answers with a 404 on every run for an organization it does not serve. In the daily check of stored attestation activities against current results, a 404 means the organization is not read on that run. The same holds when calls still fail after your retries, as with repeated 429 responses, and such a failure is not a change. For organizations that return a 200, keep the `evaluated_at` of the first one, which marks your first run for that organization.